`client.beta.organization.claude_tag.bundles.targets.retrieve` in the Python SDK reads one Bundle target, the record of a Claude Tag Bundle attached to a Slack channel or workspace. It takes the target ID and also `bundle_id`, because a Bundle target doesn't hold its Bundle's ID. The method is part of the Claude Tag API, in beta for Claude Enterprise organizations only.

```python
client = anthropic.Anthropic()

target = client.beta.organization.claude_tag.bundles.targets.retrieve(
    "btgt_011CZkZpBv9yQd6wKhAr8MnU1CZkZwPd5fSj8tMxUr3ZcH",
    bundle_id="capp_011CZkZjLP1cWxj5EtMmdgbq",
)

print(target.type)
```